The Legal Productivity Plugin is an AI-powered productivity plugin built for in-house legal teams. Anthropic publishes it in the GitHub repository anthropics/knowledge-work-plugins, which holds Anthropic's own plugins for specific job functions. Its primary home is Cowork, Anthropic's agentic desktop application, but the plugin is not limited to that product and also works in Claude Code.